O'Reilly's plugin in the Claude marketplace works from a request that the user makes to Claude. The user says what they are looking for, and, according to the listing, receives top recommendations drawn from O'Reilly's catalog. The listing names four kinds of recommended material: books, video courses, upcoming live events and curated learning plans. It adds "and more" after these four, so the list is not presented as complete.